**Q: My agent switches from planning to editing midway. How do I tell Claude without rewriting the system prompt?**

Leave the top-level system prompt identical on every request. On Claude API models with preserved thinking, such as Claude Sonnet 5.5, editing it can invalidate the thinking already in the conversation. If your model accepts system messages, append the new instruction to `messages` with `role: "system"`:

```json
{
  "role": "system",
  "content": "Plan mode is off. You can edit files."
}
```

Claude reads a message with this role as coming from you, the operator, meaning the developer running the application. Not every model necessarily accepts system messages, so confirm that yours does before relying on this pattern.